Encrypted copies of a customer's prompts and of Claude's responses, plus the metadata related to them, can be sent to a bucket that belongs to the platform company serving Claude or to that customer. This happens when the company offers Enterprise Frontier Safeguards (EFS) to its customers, which is a beta capability. The encrypted prompt and response copies are called Sealed Safety Data.